A small agency that builds restaurant websites restricts its theme-building agent to a short list of outside hosts. The first draft names a package registry, a Git host added "just in case," and `api.anthropic.com`.

Two entries should be reconsidered. With self-hosted Claude Managed Agents on Kubernetes in `gateway` mode (`egress.mode: gateway`), sandboxes reach the hosts that you list through the egress gateway, and the list should hold only what commands need.

`api.anthropic.com` comes off. These sandboxes don't need it, because your server makes the model calls. Keeping it opens an exit, since code that brings a Developer API key of its own can send data out through that address.

The Git host deserves the same scrutiny. Code in a sandbox can send data to any listed host that accepts uploads, and a Git host is one. It stays only if the agent's commands really use it.